**Q: My understanding is that after Claude Code updates, opening a background agent session means sitting through a cold restart. Is that still how it works?**

No, that changed in Claude Code 2.1.163. From that version, background agent sessions update to a new Claude Code version in the background, so opening one after an update no longer waits on a cold restart.

The same release made another adjustment for people who use `claude agents`. When you dispatch a session from the state-grouped view, it now starts in the directory that the agent view was opened from. If you open the view in a project folder and dispatch from there, the session begins in that folder.